**How do I tell my self-hosted Claude Managed Agents server which identity provider to trust? I can't find an environment variable for it.**

There isn't one. Single sign-on on a self-hosted Claude Managed Agents server is configured through `auth.issuers`, a setting that lives only in the server's YAML settings file. That file is `compose.config.yaml` for Docker Compose, or the `server.config` value of the server Helm chart on Kubernetes.

`auth.issuers` lists the OpenID Connect issuers whose tokens the server accepts, and it has no default. Every entry needs three fields: `name`, `issuer_url` and `audiences`. Also set `roles`, `default_role`, or both. The values below are placeholders:

```yaml
auth:
  issuers:
    - name: corporate-sso
      issuer_url: https://login.example.com
      audiences:
        - cma-server
      roles:
        - group: platform-admins
          role: admin
```

After editing the file, restart your servers and check that they started.